One script at a smart-thermostat maker refreshes the service keys that Claude uses across its Slack channels. The developer wants to extend it to the group of keys that arrived when the company configured Claude for on-call work.

Each group is a Claude Tag Bundle, which holds credentials for outside services, and the script changes them through the Claude Tag API (beta, Claude Enterprise organizations only). Not every Bundle is open to it. Some Bundles change only in claude.ai, and the one that an on-call setup attaches is among them.

The developer leaves that Bundle out of the script, and a person makes its changes in claude.ai. One side effect matters for any stored references: when a person replaces a secret in claude.ai, the credential gets a new ID, and the old ID returns `404`.